**Briefing: reading the confidence labels on a Brand Voice guideline**

Teams that receive brand guidelines from Brand Voice, the Tribe AI plugin for Claude Cowork, will find confidence reported for each section and calculated for the guideline as a whole.

**Section labels.** The plugin's guideline-generation skill directs Claude to present the rating beside each section header:

```markdown
## Voice Attributes (Confidence: High)
```

Sections rated Medium or Low are also meant to carry a short note covering the reason confidence is limited and what would raise it.

**What High means.** A High section is considered well-supported and actionable. It has met at least 3 of five criteria, so it need not have met all of them. The five are corroboration by 3+ sources, explicit guidance found in at least one AUTHORITATIVE source, agreement between the document analysis and the conversation analysis, instructions that are specific and actionable instead of vague principles, and the absence of unresolved conflicts.

**An example by section.** Terminology shows how the levels differ in practice. Terms explicitly listed in a style guide or glossary rate High. Terms that templates and calls use consistently, a pattern-based finding, rate Medium. When terms were observed in a single document or inferred from brand personality, the rating is Low.

**The overall score.** Section ratings are combined into an aggregate number. A result from 0.85 to 1.0 is High, one from 0.60 to 0.84 is Medium, and anything below 0.60 is Low.